Five Google Cloud surfaces can federate into the Claude API with Google-signed identity tokens: App Engine, Cloud Functions, Cloud Run, Compute Engine, and GKE with Workload Identity enabled. A team running workloads on several of them might expect to register an issuer per surface, but that is unnecessary. All five are covered by the same federation issuer, `https://accounts.google.com`, registered once with Anthropic for Workload Identity Federation. When the workloads need to be distinguished from each other, the distinction belongs in federation rules, which decide which tokens are accepted.